When a user's message to a Claude Managed Agents agent contains a URL, the web_fetch tool may fetch it by default, because the setting for this source of URLs starts at "all". The one other accepted value is "none", which stops the text of user messages from contributing fetchable URLs. In the Anthropic Terraform provider, this two-value choice lives in the `anthropic_beta_agent` resource, inside the `url_sources` block of the web_fetch config, under the name `web_fetch.url_sources.user_input`.